**The address bar never shows `/authorize`. Where do I add the hint?**

*Testing sign-up with Claude on my test server via a custom connector. I'm supposed to tack `&idp_hint=claude` onto a URL, but by the time I look, I'm already on another page.*

Your authorization endpoint is redirecting at once, so take its URL from the browser's network panel. Find the request to the endpoint there, copy the URL, add `&idp_hint=claude`, and load the result.

The parameter belongs on the authorization endpoint's URL because that's where Claude puts it when someone picks **Continue with Claude**. It asks your server to sign the person in with Claude and skip your login form. Signing in with Claude is a beta service, and its parameters can change.